**Q: For claude-quickstarts contributions, I know the docs should write out "Managed Agents", but I assumed the short form was fine in file names and logs. Can I name my file `cma.ts`?**

That name breaks the rules. The CLAUDE.md development guide in Anthropic's claude-quickstarts repository says never to use the "CMA" acronym, and the ban reaches beyond documentation. Prose and comments should say "Managed Agents" or "Claude Managed Agents". Identifiers, file names and log prefixes have to spell the term out as well. The guide's own examples cover your case: the file is `managed-agents.ts`, not `cma.ts`, and a log prefix is `[managed-agent]`, not `[cma]`. This convention applies to all quickstarts in the repository.